Every hour, a video-captioning company kills and relaunches its agent containers so they start with a fresh customer credential, and half-finished transcripts get lost each time.

The relaunch is unnecessary with Linked billing, part of Claude Platform OAuth (a Beta Service). A customer's OAuth access token lasts at most 1 hour, but the Anthropic SDK picks up each new token from a profile's credentials file without a restart. Write the token to `credentials/customer.json` in the configuration directory that also holds the profile, so that `credentials` sits beside `configs`:

```json
{
  "type": "oauth_token",
  "access_token": "sk-ant-oat01-...",
  "expires_at": 1793635200
}
```

The `expires_at` field is the moment the token expires, in Unix seconds. The file must be written before the agent starts, and written again right after each refresh that your back end performs.